Turning off the Compliance API is not a deletion. Every event that was recorded before the change remains in place, and recording resumes when the Compliance API is turned back on. The loss lies in the interval between the two changes, because activity that wasn't recorded during that time can't be recovered later.